`anthropic_access` events are the records that Access Transparency produces on Claude Platform. Each one appears in your organization's Compliance API Activity Feed and stands for an occasion when someone at Anthropic viewed your data. Access Transparency does not cover every piece of data in an organization, so these events exist only for access that falls within its coverage.